A chess-coaching app has a "How the coach thought about it" panel, filled on Claude Haiku 4.5 with a summary of the model's reasoning. On Claude Haiku 5.5 the panel is blank, although the Messages API responses still contain thinking blocks.

This is the default for Claude Haiku 5.5. A thinking block is the content block that represents the model's reasoning, and unless the request says otherwise, each one arrives with an empty `thinking` field and only a `signature`. The app has no text to show.

Summarized thinking, as the app received on Claude Haiku 4.5, has to be requested with the `display` option inside `thinking`:

```json
{
  "model": "claude-haiku-5-5",
  "max_tokens": 16000,
  "thinking": { "type": "adaptive", "display": "summarized" },
  "messages": [{ "role": "user", "content": "..." }]
}
```

With `"display": "summarized"` set, Claude Haiku 5.5 returns summarized thinking that the panel can present.